**Q: How does the Claude and MongoDB RAG cookbook open its database connection, and does a connection failure raise out of the helper?**

The March 2024 Claude Cookbook notebook wraps the connection in a Python function built on PyMongo. On success it returns a `pymongo.MongoClient`. If `pymongo.errors.ConnectionFailure` is raised inside it, the function catches the error, prints it and returns `None`:

```python
import pymongo

def get_mongo_client(mongo_uri):
    try:
        client = pymongo.MongoClient(mongo_uri)
        print("Connection to MongoDB successful")
        return client
    except pymongo.errors.ConnectionFailure as e:
        print(f"Connection failed: {e}")
        return None

mongo_client = get_mongo_client(mongo_uri)
db = mongo_client["tech_news"]
collection = db["hacker_noon_tech_news"]
```

`mongo_uri` is your MongoDB Atlas cluster's URI. The last two lines select the `tech_news` database and its `hacker_noon_tech_news` collection.